# Listing Versus Streaming Thread Events on Amazon Bedrock

A session thread in the beta Managed Agents API for Amazon Bedrock has events, and two endpoints give access to them. One lists the events and the other streams them.

| | List Session Thread Events | Stream Session Thread Events |
|---|---|---|
| Method | GET | GET |
| Final path segment | `/events` | `/stream` |
| Path parameters | `{session_id}`, `{thread_id}` | `{session_id}`, `{thread_id}` |
| Action | Lists the thread's events | Streams the thread's events |
| Event types for a built-in tool call's result | `user.tool_result` or `agent.tool_result` | `user.tool_result` or `agent.tool_result` |

Written in full, the two requests are:

```http
GET /anthropic/v1/sessions/{session_id}/threads/{thread_id}/events
GET /anthropic/v1/sessions/{session_id}/threads/{thread_id}/stream
```

**Where they differ.** The paths match up to `{thread_id}` and diverge in the last segment. Listing ends in `/events`. Streaming ends in `/stream`, which follows the thread identifier directly, with no `/events` segment before it.

**Where they agree.** Both endpoints use GET, and both identify the session and the thread in the path. They also carry the same warning about tool results: "The result of a built-in tool call can be a `user.tool_result` event or an `agent.tool_result` event, so handle both." Moving from one endpoint to the other does not remove that requirement. Code that watches for only one of the two event types can miss a built-in tool call's result, whether it reads a list or a stream.